A two-person startup is about to build an agent that navigates property management portals by clicking through them, and the founders need to decide which model to begin with.

Anthropic's May 13, 2026 guide "Best practices for computer and browser use with Claude" recommends starting with Claude Sonnet 4.6 for most tasks, calling it the best balance of clicking accuracy, reasoning and cost. Claude Opus 4.7 is the choice when stronger reasoning is wanted, particularly with high-resolution source images. Claude Haiku 4.5 remains, in the guide's words, "an excellent option when latency is the priority."

If their workflow grows more advanced, the guide says it may benefit from an orchestrator + sub-agent pattern. In that arrangement, a reasoning model handles planning and decision-making, and Sonnet or Haiku carries out the mechanical clicking steps.